Creating an environment and its environment key on a self-hosted Claude Managed Agents server is a command-line task, done from Linux (x86-64 or Arm) or from macOS on Apple silicon. The program for it is the admin CLI, `cma-server-admin`. Colleagues who would like to create agents and run sessions in a browser open the server's address and authenticate through your identity provider. The webpage that they reach is the console on your server.